**No status yet while a customer's application is open**

A missing mark is normal, and an empty status is possible before approval, when a customer has applied straight to Anthropic for Enterprise Frontier Safeguards (EFS). Looking for a mark or adding one doesn't apply here. Fetch the individual user profile once more, omitting betas prefixed with `user-profiles-` because some drop the `programs` field. The customer is the person to ask about their application if `programs.efs` (C# and Go: `Programs.Efs`) still holds no value.